**Code review: a shell script that updates a Claude Tag Slack channel**

A teammate submitted this call to Update Slack Channel, the beta Claude API endpoint that changes the settings of a Slack channel set up for Claude Tag:

```bash
ID=C0456EFGH
curl -o /dev/null -w '%{http_code}' \
    https://api.anthropic.com/v1/organizations/claude_tag/slack_channels/$ID \
    -H 'Content-Type: application/json' \
    -H "Authorization: Bearer $ANTHROPIC_API_KEY" \
    -d '{"settings": {}}'
```

**Comment 1: wrong identifier.** The `id` path parameter must be the channel's identifier that starts with `slch_`. A value like `C0456EFGH` is the kind found in the response under `slack.channel_id`, next to `slack.workspace_id` (such as `T0123ABCD`). It is separate from the top-level `id`, which sits beside `type`, `created_at`, `updated_at`, `settings` and `sources`.

**Comment 2: the body is thrown away.** Writing output to `/dev/null` discards `error.details.error_code`, the field where this endpoint puts its specific error codes. Keep the body, and remember that general Claude API HTTP errors can come back as well.

**Comment 3: headers.** The endpoint treats `anthropic-version` and `anthropic-beta` as optional. The first is a string and the second is an array of `AnthropicBeta`. The revision adds both.

Revised call, with `$ID` set to the `slch_` identifier:

```bash
curl https://api.anthropic.com/v1/organizations/claude_tag/slack_channels/$ID \
    -H 'Content-Type: application/json' \
    -H 'anthropic-version: 2026-10-21' \
    -H 'anthropic-beta: experimental-claude-tag-2026-10-21' \
    -H "Authorization: Bearer $ANTHROPIC_API_KEY" \
    -d '{"settings": {}}'
```